**Need the exact list for an internal upgrade checklist: what breaking changes is the Anthropic Python SDK allowed to put in a minor release?**

There are three kinds. The `anthropic` package generally follows SemVer conventions, but these backward-incompatible changes may be released as minor versions:

1. Changes that affect static types only and don't break runtime behavior.
2. Changes to library internals that are technically public but aren't intended or documented for external use.
3. Changes that aren't expected to have an impact on the vast majority of users in practice.

For your checklist, that suggests rerunning type checks, looking for any reliance on undocumented internals, and testing unusual usage. A move to a new Claude API version belongs elsewhere on the list, since that comes with a new major version of the SDK.